**Where should my LLM gateway credential live so Claude Code stops asking me to log in on first launch?**

It has to be somewhere Claude Code reads ahead of first-run setup. For `ANTHROPIC_AUTH_TOKEN`, three places qualify: an export in your shell, the `env` block of `~/.claude/settings.json`, or managed settings. A shell export looks like this:

```bash
export ANTHROPIC_AUTH_TOKEN=your-gateway-token
```

The answer changes if your gateway takes its credential from the `x-api-key` header. Then add the `apiKeyHelper` setting, a command that supplies the key, to `~/.claude/settings.json` or to managed settings instead.

Avoid a project's `.claude/settings.json` or `.claude/settings.local.json` for this, since in interactive sessions their `env` blocks apply only after the first-run wizard and trust prompt.